# Choosing `mcpScheduledTaskApprovalLifetimeDays` for file exchange in Claude Desktop on 3P

A managed MCP server is a connector that an administrator deploys to users' devices. From Claude Desktop 19.56994.0, a scheduled task running on its own neither sends files to such a server nor saves files from it until the task's user has approved. One approval covers sending and a different one covers saving. Files that a tool returns inside its result are the exception to this rule. Tasks that already exist are affected too, so tell their users before you roll out the update.

The key `mcpScheduledTaskApprovalLifetimeDays` decides which approval counts.

**Leave the key unset if an approval from ordinary work should carry over.** The user opens a task or a local Code session, asks Claude to exchange a file with the server, and approves. This choice fails when `mcpPersistentAlwaysAllowEnabled` is `false`: the approval then ends with the session, and unattended runs exchange no files.

**Set `1` or more if each task should be approved individually and for a limited time.** The user starts a run of the scheduled task and approves inside that run. The approval applies to that one scheduled task and lasts the number of days you set, even where `mcpPersistentAlwaysAllowEnabled` is `false`. An approval given in any other session is ignored. This value has a wider effect as well: users can then save approvals in scheduled tasks for other connector tools and for deleting files in a folder.

**Set `0` if runs without a person present should not move files.** No approval counts, so a run that nobody attends exchanges no files with the server, apart from files inside a tool's result.